A finance manager asks a developer for an expense bot that offers seven choices under every report, one of them worded as a full sentence. The developer wonders whether the chat message can carry all of that.

It cannot. According to the message card reference in the Zoom plugin (a partner-built Claude plugin in the anthropics/knowledge-work-plugins repository), a Zoom Team Chat chatbot message holds at most 5 buttons, and each button's text is limited to 40 characters. Buttons live in an `actions` component and trigger webhooks when clicked. The developer therefore trims the choices and shortens the labels, as in the reference's approval example, which uses three:

```javascript
{
  "type": "actions",
  "items": [
    { "text": "Approve", "value": "approve_500", "style": "Primary" },
    { "text": "Reject", "value": "reject_500", "style": "Danger" },
    { "text": "View Details", "value": "details_500", "style": "Default" }
  ]
}
```